# From Delta to Display: Pacing Streamed Claude Text

A streamed Claude reply reaches an application as deltas, which are small fragments of new content. Showing them involves two separate choices: how to obtain the fragments, and how often to put them in front of the user.

**Obtaining the fragments.** At the level of the raw Server-Sent Events stream, text lives in `content_block_delta` events whose `delta.type` is `text_delta`, in the field `delta.text`. The `content_block_start` event before them declares a `content_block.type` of `text` and supplies an empty string. A TypeScript SDK program can filter for those delta events itself, but the `text` event is simpler: `stream.on("text", ...)` calls its listener with nothing but the delta string.

**Pacing in a terminal.** Output should be flushed right away, so each delta goes straight to `process.stdout.write()`.

**Pacing in a browser.** A render per token can mean excessive DOM updates, so buffering a few tokens first is worth considering. The sketch below reads a stream that a server relayed with `new Response(stream.toReadableStream())`. Here `res` is the response from that server, `output` is a page element, and the batch size of five is an arbitrary example.

```typescript
import { MessageStream } from "@anthropic-ai/sdk/lib/MessageStream";

const stream = MessageStream.fromReadableStream(res.body!);
let pending: string[] = [];

const render = () => {
  output.append(pending.join(""));
  pending = [];
};

stream.on("text", (delta) => {
  pending.push(delta);
  if (pending.length >= 5) render();
});

await stream.finalMessage();
render();
```

The closing `render()` draws any fragments left over from the last batch. Relaying a stream this way forwards every event, thinking and tool calls included; if users should not see those, the server should send only the text.